**Code review: sending the EFS user profile ID**

*Context.* The change adds Enterprise Frontier Safeguards (EFS) support to an application on Claude Platform. The team uses the whole-application path, in which one approved user profile covers everything the application sends. The author added this HTTP header, shown with a placeholder for the ID, to the application's chat requests only:

```http
anthropic-user-profile-id: <USER_PROFILE_ID>
```

**Comment 1: coverage.** The header name is right, but the summarization job also calls Claude and doesn't send it. On this path the profile ID goes on every request, so please add the header there too.

**Comment 2: workspace.** Confirm that both kinds of request go through the workspace that has EFS on. The ID is meant to be sent through that workspace.

**Comment 3: logging.** The log line records the message ID and the user profile ID, with a note that the profile identifies the customer. It doesn't. One profile is shared by the whole application, so it can't distinguish one customer from another. Record the ID that we use for the customer alongside each message ID.

**Comment 4: key and bucket.** The description suggests reusing this profile ID for a setup with a different key and bucket. Please drop that, because this profile is to be used only with the key and bucket that we hold.

**Comment 5: verification.** Once Anthropic has approved the profile, and before real traffic starts, send test requests and look for new objects in our bucket.